A warehouse supervisor named Deepak has just installed Anthropic's Operations plugin. He wants a written procedure for handling returned pallets, but he doesn't know what to type to get started. The plugin's process-doc skill, which documents a business process as a standard operating procedure (SOP), is invoked as a slash command:

```
/process-doc $ARGUMENTS
```

`$ARGUMENTS` stands for whatever follows the command. The skill's argument hint is `<process name or description>`, so Deepak can supply either a short name for the process or a description of it. With a name, his command looks like this:

```
/process-doc returned pallet handling
```

He could also replace the name with a few sentences about how returned pallets move through the warehouse today, since a description is an accepted argument too.